A summer intern is handed the twelve background pages that explain what a company does, who runs it and who buys from it, and is told to illustrate them. In Anthropic's initiating-coverage report template (equity-research plugin, anthropics/financial-services repository) these are the Company 101 pages, 6-17, and they call for 6-8 charts.

The template lists eight, numbered 7 to 14: a business model diagram as a flow chart, a horizontal company timeline, funding history as a bar chart with a valuation line, an organization chart, a product portfolio matrix, customer segmentation as a pie or tree map, a geographic revenue breakdown, and customer cohort retention. Producing all eight reaches the top of the stated range, and six meets the bottom of it. The intern also has to embed the charts within the text, because the template does not allow standalone chart pages.